Staff at Nokuthula's insurance brokerage have been wiring their own locally running tool servers into Claude Desktop. She owns the Enterprise plan organization, has no device management tool, and so far has relied on emails asking people to stop.

She can enforce it from Organization settings > Plugins > Connectors (beta) by turning off "Allow local MCP servers." Local MCP servers that users add in Claude Desktop then don't start. That switch leaves one gap: desktop extensions can still run local servers. To stop those as well, she also chooses "Block all desktop extensions" in the same place.

Both controls need Claude Desktop 4.29.0 or later and follow the account, so a personal account is unaffected. If a policy on a computer sets the matching key, that policy wins there.